**Changing a Zoom meeting after it is created**

Renaming, rescheduling or lengthening a Zoom meeting means sending new values for `topic`, `start_time` or `duration`. Behavior inside the meeting is set through a `settings` object, where `auto_recording` accepts `'local'`, `'cloud'` or `'none'` and sits beside `host_video`, `participant_video`, `join_before_host`, `waiting_room` and `mute_upon_entry`. One possible settings object looks like this:

```javascript
settings: {
  host_video: true,
  participant_video: false,
  join_before_host: false,
  waiting_room: true,
  mute_upon_entry: true,
  auto_recording: 'none'
}
```

As shown in the Zoom plugin's Meeting Automation guide, these changes go to the Zoom REST API as `PATCH https://api.zoom.us/v2/meetings/{meetingId}`.